An archivist's tool for captioning museum photos has a Pause control. Behind it, the app sends `user.interrupt` to a Claude Managed Agents (beta) session and displays "paused, resume any time". A user came back much later to find that the job had ended with `timeout_error`.

The captioning job is a workflow run, the execution of a multi-phase dynamic workflow the agent started. An interrupt is not a dependable pause for such runs. After a `user.interrupt`, the session's runs might pause or might keep running, and their events might not show which. Even when a run is paused, its lifetime might keep passing, so it can end with `timeout_error`.

The app should drop the open-ended promise, handle `timeout_error` as a possible ending, and send a `user.message` asking the agent either to continue or to stop its runs.